A business dashboard, a booking system, a product catalog or a service directory can each be built as a no-code app in Claude, according to a marketplace listing that also mentions membership communities, customer portals and CRM apps. Employee onboarding, team workspaces and internal tools appear on the same list, along with school apps, event apps and event registration. The connector whose listing names these use cases is Jotform App Builder.